**I pointed a second workspace at the EFS bucket we already use, and fresh objects keep landing under `slab/`. That confirms the new workspace is live, right?**

It doesn't. When another workspace already sends data to the same Amazon S3 bucket, new objects don't show that this workspace's change took effect. Ask your Anthropic account team before you send real traffic to it.

The account team is also the contact for the opposite symptom in customer-owned storage, a feature of Enterprise Frontier Safeguards (EFS, in beta). If 4 hours pass after you make the change and no new objects have appeared under `slab/` or `safeguards-data/slab/`, contact them.